"Scaling agentic coding across your organization," an Anthropic guide with insights as of August 2025, lists five examples of specialized agents that teams can build on agentic coding platforms like the Claude Code SDK. The five are intelligent on-call automation, migration and modernization specialists, continuous documentation engines, performance optimization agents, and regulatory compliance agents.